A request such as "draft a thread", "generate posts for X", "create X content" or "write a tweet" asks for new material to publish on X (Twitter). In the X Content Intelligence plugin for Claude, one skill is meant for requests like these, and it bases the content it produces on community insights and trends. That skill is called x-content-generator.